**Why a scheduled Claude run didn't fire while the laptop slept**

If the computer is asleep or the Claude Code Desktop app is closed, a task tied to that machine cannot fire. This is the behavior of a local scheduled task, which in exchange reaches the user's files and tools directly, survives restarts and doesn't depend on an open session. Work that must happen while the computer is off, or that should begin on an API call or a GitHub event, belongs in a Claude Code cloud scheduled task.